**Glossary: five terms in a Claude CMEK setup on Google Cloud KMS**

**Customer-managed encryption key (CMEK).** A key that you create in Google Cloud KMS, give Anthropic access to, and put to use in Claude Platform, Claude Enterprise, or Claude Models on Google Cloud (Anthropic managed). Three things must be true first: CMEK is turned on for your organization, the Compliance API is on, and Anthropic has approved your organization for Access Transparency.

**Organization label.** A label on the Cloud KMS key whose name is `anthropic-org-<ORGANIZATION_UUID>` and whose value is `true`. The UUID is your Anthropic organization ID, written in lowercase with no `org_` prefix. A key you already own can be used, but it needs this label first.

**Full resource name.** The string that the person adding the key in Claude needs. In the Google Cloud console, go to the key ring details page, open the key's **Actions** menu and click **Copy resource name**. It has this shape:

```text
projects/<your-project-id>/locations/<region>/keyRings/<your-keyring-name>/cryptoKeys/<your-key-name>
```

**Data Access audit logs.** The Cloud KMS logs (Data Read and Data Write) that let Cloud Logging record Anthropic's use of your key. They are off by default, so someone has to turn them on. They belong to the same group of Google Cloud prerequisites as an enabled Cloud KMS API and `roles/cloudkms.admin` or equivalent rights, which cover creating key rings and keys and setting IAM policy on them.

**Domain restricted sharing.** The Google Cloud constraint `constraints/iam.allowedPolicyMemberDomains`. If your Google Cloud organization enforces it, the grant to Anthropic's service account is blocked. The two ways around it are a project-level exception or allowing Anthropic's Cloud Identity customer ID, which you get by contacting Anthropic.